# Decision guide: which request body does an Asana write need?

This guide draws on the asana-api skill's reference in Anthropic's claude-tag-plugins repository. Choose the branch that matches what you are sending to the Asana REST API.

**Are you creating or updating an ordinary object?** Send JSON in the `data` envelope, the wrapper `{"data": {...}}`. The result returns under `data`, just as reads return `{"data": ...}`. A failure instead returns `{"errors": [{"message","help","phrase"}]}` and omits `data`, so look at `.data` or `.errors` and never at the top level.

**Are you setting a custom field on a task?** Use `PUT /tasks/{gid}`, where a `gid` is Asana's string identifier, and set `data.custom_fields` to `{"{field_gid}": value}`. Pick the value this way:

- A string or number is sent as it is.
- An enum choice is sent as the option's `gid`, found among the `enum_options` from `GET /custom_fields/{custom_field_gid}`.
- `null` clears the field.

**Are you uploading a file?** JSON does not apply, because `POST /attachments` expects `multipart/form-data`. The skill's `asana` helper sets a JSON content type, so run `curl` directly with these arguments:

```
-F "parent=TASK_GID" -F "file=@-;filename=report.pdf;type=application/pdf" < /path/to/file
```

The file arrives on stdin under a plain name that you typed, never its original name. Fall back to `application/octet-stream` if you are unsure of the type.

**Are you attaching an external link rather than a file?** The endpoint is still `POST /attachments`, but the request consists of curl `--form-string` fields: `resource_subtype=external`, `parent`, `url` and `name`.